Async tools on the Claude Messages API let an application answer a slow tool call with a `tool_result` whose `status` is `"running"` and deliver the outcome later. The API never requires such a call to end. The risk shows up when an application stops work on a conversation, for example because the user cancels or the process shuts down, and later sends that conversation again. The call's latest result still reads `running`, so Claude might wait for a result that never arrives.